Running one of Anthropic's Covered Models on Microsoft Foundry means 30 days of data retention, unless you qualify for zero data retention with those models. Instructions exist for using them with 30-day retention via Claude Console, but a Foundry customer should set those aside. The right instructions are at https://support.claude.com/en/articles/15425996-data-retention-practices-for-covered-models, in the support article named "Data retention practices for Covered Models".